**Where Team and Enterprise data is kept besides the chat history**

While writing an onboarding guide for new staff, an office administrator at an architecture firm drafts this sentence: "Whatever appears in your Claude history is the only data that is kept." The firm uses a Claude Team plan, and she wants to confirm the line before circulating the guide.

The sentence needs correcting. For Claude Team and Enterprise plans, the conversation history shown in the product is only one part of the picture. Anthropic also retains data in its backend systems, and the terms of that retention are described separately in the Anthropic Privacy Center.

An accurate guide would say that prompts and conversations are maintained so staff can see their history, that deleting a chat removes it from that visible history, and that Anthropic also retains data in backend systems. For the retention terms themselves, it can point readers to the Privacy Center.